**Is there anything official from Anthropic about which transport to pick for a new MCP server on Claude.ai?**

There is a draft. The GitHub repository anthropics/claude-ai-mcp, Anthropic's communication hub for MCP (Model Context Protocol) integration in Claude.ai, holds the file `drafts/announcement-sse-deprecation.md`, titled "Streamable HTTP recommended for new MCP servers". It recommends that all new MCP servers use the Streamable HTTP transport instead of SSE (Server-Sent Events). The document's type is given as Deprecation, and its status reads "Draft - needs comms review". That status means the file is a draft still marked as needing communications review, so its recommendation should be read as draft wording and not cited as a finalized announcement.